A school district is buying devices for remote classes that run as Zoom meetings inside its learning portal. The procurement officer is weighing iPads, Android tablets, Microsoft Surface devices and Chromebooks, and she wants to know which behave like phones and which like computers.

The browser support reference in the Zoom plugin for Claude, a partner-built plugin in the anthropics/knowledge-work-plugins repository, maps each device to an existing platform for the Zoom Meeting SDK for Web. An iPad has the same support as iOS Safari, and an Android tablet the same as Android browsers. A Microsoft Surface matches Windows desktop browsers, and a Chromebook matches desktop Chrome.

Because sending a screen share and editing a whiteboard are unsupported on iOS/iPadOS and Android, she picks Surface devices or Chromebooks for teachers who present.